**Planning the subcommands of an internal vault tool for Claude Managed Agents**

An operations group wants a small command-line program, `vaultctl`, for the vaults it keeps in Claude Managed Agents (beta). A vault is a container for credentials that Anthropic manages on the developer's behalf. The first release handles vaults only, and each subcommand wraps one API operation.

| Subcommand | HTTP request | Operation | Python / TypeScript (`client.beta.vaults.`) | Go (`client.Beta.Vaults.`) |
| --- | --- | --- | --- | --- |
| `new` | `POST /v1/vaults` | CreateVault | `create` | `New` |
| `ls` | `GET /v1/vaults` | ListVaults | `list` | `List` |
| `show` | `GET /v1/vaults/{vault_id}` | GetVault | `retrieve` | `Get` |
| `edit` | `POST /v1/vaults/{vault_id}` | UpdateVault | `update` | `Update` |
| `rm` | `DELETE /v1/vaults/{vault_id}` | DeleteVault | `delete` | `Delete` |
| `archive` | `POST /v1/vaults/{vault_id}/archive` | ArchiveVault | `archive` | `Archive` |

Two subcommands take no ID, because `/v1/vaults` itself serves creation and listing. The other four require a vault ID. `rm` and `archive` stay distinct, since the API treats deleting and archiving as different operations with their own endpoints. A later release can add a credential-level `archive`, backed by ArchiveCredential at `POST /v1/vaults/{vault_id}/credentials/{credential_id}/archive`; in Python and TypeScript the credential methods sit under `client.beta.vaults.credentials` with the same six names.

The remaining choice is SDK or plain HTTP. With the SDK, calls on `client.beta.vaults.*` get `anthropic-beta: managed-agents-2026-04-01` added for them. Over plain HTTP, `vaultctl` has to send that header on every request, together with `anthropic-version` (for example `2026-10-21`) and the API key, placed in `x-api-key` or sent as `Authorization: Bearer <key>`.